A product counsel has one hour to check a long draft before a meeting. He wants to start with the references most likely to be made up.

The aia-generation skill in Anthropic's ai-governance-legal plugin points him to citations tagged `[verify-pinpoint]`. This tier applies to pinpoint citations from model knowledge: specific EU AI Act article numbers, annex references, Colorado AI Act subsections, NYC LL 144 rule sections, and sub-paragraph letters. According to the skill, these carry the highest fabrication risk and should always be verified against a primary source.

The other two model-knowledge tiers are `[verify]`, for real citations that should be checked, and `[settled]`, for stable references that still need verification before certifying but at lower priority.